A platform engineer restarts his team's services often during deployments and wants to know what a Zoom integration leaves behind in its cache when it stops. The service is based on the Zoom plugin's Server-to-Server OAuth with Redis example from Anthropic's knowledge-work-plugins repository, which shuts down gracefully through a `cleanup` function in `index.js`:

```javascript
const cleanup = async () => {
  console.log('Shutting down gracefully...');
  await redis.del('access_token'); // Clear cached token
  server.close(() => {
    redis.quit(() => process.exit());
  });
};

process.on('SIGTERM', cleanup);
process.on('SIGINT', cleanup);
```

The function runs on two signals, `SIGTERM` and `SIGINT`. It deletes the cached token with `redis.del('access_token')`, closes the server, quits Redis and exits the process, in that order. Since the key has been removed, the first protected request after a restart finds no token in Redis, and the middleware requests a new one from Zoom.